**Q: Which kinds of Claude agents is Anthropic's "Payments, account numbers, and financial records" prompt meant for? Ours only summarizes customer account histories.**

Anthropic recommends adding that block to the system prompt of agents that handle payments, account numbers, or figures other people rely on. It also advises using it when no payments are involved, because the first three sentences apply to any agent handling customer records, including yours:

```text
Do not copy full account numbers, full card numbers or full government ID numbers into files, messages or notes unless the task needs them in full. Check who will read the result before you include any of these. Use the last four digits where a reference is enough.
```

Under those lines, a summary that merely points to an account should carry its last four digits. Copy the full block word for word, and test it on your tasks, since it guides Claude without enforcing anything.